**Briefing for a budget owner: four questions about a Claude API agent bill**

The unit used below is cost per completed task, because a failed attempt still bills its tokens.

**Which savings are free?** For agent work that runs unattended, prompt caching (reusing an already processed prompt prefix) is the largest lever that costs no quality. Batch processing comes second: requests are handled asynchronously at 50% off every token. Managed Agents sessions are the exception, since batch processing is not available for them.

**Can a tool-using agent get the batch price?** Sometimes, after a redesign. In the worked example in Anthropic's cookbook, the inputs of a tool loop were pre-fetched so that the loop became one batch request. That version ran at roughly half the cost of the interactive configuration, but it held its pass rate less firmly. Ask the engineers for the pass rate next to the price.

**Why not lower the output cap?** The cap, `max_tokens`, makes each attempt look cheaper without making results cheaper. In Anthropic's coding runs a tight value truncated a large share of attempts, few of which were solved, and the number of solves fell in step with the spend. Cost per solved task did not improve, so the cap should stay a backstop.

**Why might output charges rise after a model change?** Some Claude models always think before answering. A workload that previously ran without thinking can bill more output tokens once it moves to such a model. On those models the main control over thinking spend is the effort parameter.